**Q: Heard Claude Haiku 4.5 is "legacy" now. So it's already retired? Where do I check shutdown dates?**

Legacy doesn't mean retired here. The status of Claude Haiku 4.5 is Active (legacy), and the model is still available. Anthropic's commitment is that retirement comes not sooner than October 15, 2026. That date is the earliest possible retirement, one year after the October 15, 2025 release, and doesn't say that the model shuts down on that day.

To check status, use the Model deprecations page in the Claude Platform documentation, where Anthropic records lifecycle status and retirement commitments for every Claude model:

https://platform.claude.com/docs/en/about-claude/model-deprecations

Since Claude Haiku 5.5 is the current Haiku model, Anthropic advises Haiku 4.5 users to consider migrating to it, and offers a migration guide on what changes.